**If an MCP server acknowledges my `tasks/cancel`, it has to stop the work, right?**

It doesn't. The Model Context Protocol's Tasks Extension, SEP-2663 (created 2026-04-27), defines task cancellation as cooperative. A `tasks/cancel` request communicates what the client wants, and the server decides whether to act on it and when. The server's only obligation is to acknowledge the request; halting the underlying work is not required of it. As a result, nothing guarantees that the task ever moves to the `cancelled` status. A server that replies with the empty acknowledgement and lets the task run to the end is still within the rules, so client code shouldn't assume that an ack means execution ended.